The "active members" figure on a gym owner's dashboard looks too high. He suspects that it includes paused memberships, and he can't tell whether the number is from this morning or last week.

He made the dashboard with Claude Data, so both answers are on the chart. Claude writes a query for the data each chart needs and runs it against the connected data source. Each chart shows that query, so he can see exactly what it's counting, along with when its data was last refreshed. He opens the chart's query to see how Claude got the number. If it isn't counting what he meant, he tells Claude what to change, for example, "Leave out paused memberships." Claude Data is available on Pro, Max, Ultra, Team, and Enterprise plans.